Adding one sentence to Claude's existing guidance for a set of tools means sending the old sentence along with the new one, since the update overwrites what was there. In the Python SDK:

```python
client = anthropic.Anthropic()

bundle = client.beta.organization.claude_tag.bundles.update(
    "capp_011CZkZjLP1cWxj5EtMmdgbq",
    instructions=(
        "Check the support runbooks before you answer a customer question. "
        "Look for an open issue before you file one."
    ),
)
```

The parameter is `instructions` on a Claude Tag Bundle (a named set of access attached in Slack), and `instructions=""` empties it. Sessions begun after the call get the text, which must obey the rules for Bundle instructions. The Claude Tag API is in beta, for Claude Enterprise organizations only.